A software consultancy migrates legacy source files with Claude Opus 5.6, sending them from a Go tool as large asynchronous jobs. Some converted files are enormous, and a teammate has heard of a way to allow much longer outputs in such jobs. Another suggests trying Claude Sonnet 5.6 if Opus can't do it.

The option they have in mind is the `output-300k-2026-03-24` beta for the Message Batches API. It raises the cap on `max_tokens`, a request's output limit, to 300,000 for batches on supported models. It is not supported on Claude Opus 5.6 or Claude Sonnet 5.6, so neither the current model nor the proposed swap gets the higher cap.

On a model that does support the beta, the Claude Go SDK enables it with `Betas: []anthropic.AnthropicBeta{"output-300k-2026-03-24"}` on `BetaMessageBatchNewParams`, submitted through `client.Beta.Messages.Batches`.